**`type`, `id`, `title`, `status` and the timestamps of a session**

On a Claude Managed Agents session object, `type` is always `"session"`, `id` is the unique session ID and `title` is a human-readable name. `status` takes one of four values: `idle`, `running`, `rescheduling` or `terminated`. `created_at` and `updated_at` are strings in ISO 8601 format. A further field, `metadata`, is an object of user-provided key-value pairs and is limited to 8 keys.